**An assumption to check:** A redeploy keeps every database record, so our agents' files must be safe too when we put self-hosted Claude Managed Agents 0.16.x back on Kubernetes. Right?

**Answer:** Records and files are different matters. A redeploy does keep every record, but when the old release is 0.16.x or earlier, sessions can lose their `/workspace` files as it starts. Copy the files that you need beforehand, once your clients and workers are stopped and before the old release comes up. Your platform makes this more pressing: recovering those files is possible only on Docker Compose. On Kubernetes, the copy that you take ahead of time is what you'll have.